Claude Models on Google Cloud (Anthropic managed) works with a customer's existing Google Cloud IAM credentials. Anthropic, which operates the offering and announced its general availability on October 22, 2026, gives the reason this matters: teams can stay within the tools and permissions they already manage while using the full set of Claude Platform features through Google Cloud.